**I'm the Primary Owner of our Claude Team org. Can I make my cofounder a Primary Owner too, so we share it?**

Sharing isn't possible, because a Claude Team or Enterprise organization can have only one Primary Owner. What you can do is hand the role over. As the current Primary Owner:

1. Click the Role dropdown next to your cofounder and select "Primary Owner."
2. In the modal that appears, type their email address to confirm and transfer ownership.

Treat this as a transfer. Completing those steps moves the role to your cofounder, and you no longer hold it, so go through with it only if you intend for them to take over as Primary Owner.